A hand-written migration script and a one-replica deployment file sit in the repository of a language-school scheduling product. The developer wrote them on the guess that hosting an agent backend on Kubernetes meant creating tables and wiring a network endpoint herself.

Neither file is needed for self-hosted Claude Managed Agents. The release archive includes a Helm chart named `cma-server` that does both jobs: it applies the database schema, and it runs two servers behind a Kubernetes Service. All of this lives in the namespace `cma-server`.

Her share of the work is the PostgreSQL database itself, version 16 or later, which stays outside the chart and has to be reachable from the cluster. Tool execution is also outside this chart's job. The archive's second chart, `cma-sandboxes`, runs the sandbox pods in the namespace `cma`.